# One reading, one test, one draft: three Claude Fable 5.1 instructions against surplus work

Three instructions that Anthropic supplies for Claude Fable 5.1 share a shape: each tells the model to do a thing once.

**One reading.** A coding task can often be understood in several ways. The scope prompt has the model implement the interpretation that the task's wording and the surrounding code support most directly, name that assumption in its summary, and write nothing for the competing interpretations.

**One test for each stated behavior, roughly.** The same prompt lets the model verify by any means, including scratch scripts and quick checks that need not be kept. Those checks must not become additional permanent test files. Tests are committed only if the task calls for them or the repository already keeps tests for that kind of change, and they are sized like the test files next to them.

**One draft.** At `xhigh` or `max` effort, a separate note addresses long deliverables such as a complete code file, a multi-section document, or a large table or dataset. Its warning reads:

```text
Composing an entire output or deliverable in full as reasoning and then again as a reply would double the length of the turn without improving the result, so don't do that.
```

The note assigns reasoning space to understanding the request, checking the inputs that the answer depends on, and settling structure and other hard decisions. Writing belongs in the output space.

Using the note takes two steps. It goes at the end of the user message, and the placeholder in its opening sentence needs a real number:

```text
Everything produced in one reply, including any reasoning or drafting done before the reply, counts toward a single limit of about [max_tokens] tokens.
```

Replace `[max_tokens]` with the request's actual `max_tokens` value, 64,000 for example. On prose and code requests the note shortens thinking considerably.